**`file_id` in the Claude API Delete File endpoint**

`file_id` is the only path parameter of Delete File, the endpoint in the Claude API's beta reference that deletes a file. Its type is string, and its value is the ID of the File that should be deleted. It fills the last segment of the URL:

```
DELETE /v1/files/{file_id}
```

An example value is `file_011CNha8iCJcU1wXNR6q4V8w`.